**When did it last run, and when is it due?**

Ingrid, a finance analyst, asks her engineer when the automated order report last ran and when the next ones are coming. The engineer has been working this out from email timestamps.

The answer is stored on the deployment, the configured instance of the agent in the Claude API's Managed Agents beta. `GET /v1/deployments/{deployment_id}` returns it, and Anthropic's example response has this `schedule` object:

```json
{
  "expression": "0 9 * * 1-5",
  "timezone": "America/Los_Angeles",
  "type": "cron",
  "last_run_at": "2026-03-16T16:00:09Z",
  "upcoming_runs_at": [
    "2026-03-17T16:00:00Z",
    "2026-03-18T16:00:00Z"
  ]
}
```

The `type` is `"cron"`, and the `expression` means 9:00 on weekdays, paired with the `timezone` beside it. `last_run_at` is one timestamp, while `upcoming_runs_at` is an array. A schedule is optional, so not every deployment has one.